# How to run user interviews with the Design plugin's user-research skill

The `user-research` skill lives at `design/skills/user-research/SKILL.md` in the Design plugin of Anthropic's knowledge-work-plugins repository. Its job is to help plan, conduct and synthesize user research, and these steps apply it to an interview study.

**1. Trigger the skill.** A request containing "interview guide" activates it, as do "user research plan", "usability test", "survey design" and "research questions". Asking for help with any aspect of understanding users through research also qualifies.

**2. Check that interviews suit the goal.** The skill recommends them for a deep understanding of needs and motivations. It suggests 5-8 participants and 2-4 weeks.

**3. Write the research plan.** This deliverable states objectives, methods, timeline and participants.

**4. Build the interview guide.** The guide contains questions, probes and activities, and the skill structures it in five parts that add up to 50 minutes:

- Warm-up (5 min): build rapport and explain the session.
- Context (10 min): understand the participant's current workflow.
- Deep dive (20 min): explore the specific topic.
- Reaction (10 min): show concepts or prototypes.
- Wrap-up (5 min): ask whether anything was missed and thank the participant.

Concepts and prototypes appear only in the fourth part, after the workflow and the topic have been discussed.

**5. Report the results.** The last two of the skill's four deliverables present what was learned. The synthesis report sets out themes, insights and recommendations, and the highlight reel gathers key quotes and observations.